**Q: So when Anthropic's sales team files tickets with Claude Cowork, the post still waits for approval, right? And how much faster is it?**

Right, the ticket is posted after approval. In Anthropic's guide "How teams at Anthropic use Claude Cowork," a rep copies a customer Slack thread into Claude Cowork and asks it to summarize the thread, create the ticket and post it to the finance-tickets channel after approval. Anthropic puts the time at thirty seconds versus three to five minutes.

The guide mentions another shortcut from the sales team. One member used Claude Cowork to bulk-correct a field that was wrong across hundreds of Salesforce records, a fix that would otherwise have meant a manual afternoon or a ticket to ops.